**Q: I'm brand new to Claude Platform on AWS and want to manage it with Terraform. The provider block asks for a workspace ID, but I don't have any workspace yet. Where does it come from, and can I use whatever region I like?**

Your first workspace is made outside Terraform, in the AWS Console. Once it exists, look up its ID and put it in the `workspace_id` argument of the Anthropic Terraform provider block.

The region follows from the workspace. Set `aws_region` to the AWS region of the workspace you created. For a workspace in `us-west-2`, the block looks like this:

```hcl
provider "anthropic" {
  platform       = "aws"
  aws_region     = "us-west-2"
  aws_account_id = "123456789012"
  workspace_id   = "wrkspc_01AbCdEf23GhIj"
}
```

All four arguments are required on this platform, which is why you need the workspace before writing a working block.